Jonas built a server that lets an AI application cancel rehearsal-room bookings for a music school. Sometimes the request doesn't say which room is meant, and he would also like the person to say yes before a booking disappears.

Elicitation in the Model Context Protocol (MCP) covers both needs. Unlike tools, resources and prompts, which servers expose, elicitation is a primitive that MCP clients expose. It allows a server to request more information from the user or to ask for confirmation of an action.

Jonas's server asks for user input with the `elicitation/create` method, once for the missing room and once to confirm the cancellation. These requests are delivered through the Multi Round-Trip Requests pattern, which is how MCP servers request input from a client. A client can declare the capability in a request's `_meta` field, with `"elicitation": {}` under `io.modelcontextprotocol/clientCapabilities`.